**Decision guide: can the Quality Register answer my question?**

The Quality Register is the live dashboard in which the Claude for Manufacturing plugin lists nonconformances (NCRs) that were run through it. These questions show where it helps and where it stops.

**How many items are open, overdue or awaiting approval?** It answers this for the NCRs it tracks. After the banner, the header prints those three counts from the records, each with example rows below. The open items table comes next, then the recurrence and supplier-caused flags, and last the closed items with their close dates in a collapsed `<details>` section.

**Is this item late?** That depends on its due date. A row counts as overdue when it is not closed and its due date falls before today. Rows lacking a date are marked *no due date*, and the register calls them neither overdue nor on time.

**Are there NCRs the register has missed?** It can sometimes say. Provided the M365 quality library is readable in that run, a read-only check may produce a separate "In the library, not in this register" list. The check writes nothing to the library.

**Can I read the full NCR or 8D here?** No. Each appears by reference only, as an identifier and a one-line summary, and content from a redacted customer pack never appears. The page is still internal, since it holds customer names and customer-notification deadlines.

**What is open across both of our sites?** No single page shows that, as there is no combined multi-site view yet. Two sites have two Quality Registers and two Operations dashboards. Every title and record key carries its site, and records never cross into another site's dashboard.